A checkout helper for a clothing store has thinking turned off, and it sometimes names the better coupon order in its first sentence and contradicts itself three lines later. The developer wants to understand the cause.

Claude writes a response one token at a time, where a token is a word or part of a word. Without thinking, the opening words are already the answer, which leaves Claude no room to test an idea or catch a mistake first. Thinking on Claude Platform supplies that room: Claude restates the problem, tests approaches, checks results, and drops paths that don't hold up, and only then writes the answer from that work.

Take a $120 jacket with 25% off, a $15 coupon, and 8% tax. Discount first gives $75.00 and coupon first gives $78.75, so the answer is $81.00. In the Messages API, set `thinking` to `{"type": "adaptive"}`.